Nobody should have to upload a part master when the plant's ERP, whether NetSuite or Infor M3, is already connected. To avoid that kind of redundant request, the Claude for Manufacturing plugin first learns which connectors are live and only then asks for documents. Any requested item that a live connector supplies is marked `(skip — <system> is connected)`, a decision made per line from the connector results of Step 1 instead of a preset list. This ordering is why the `onboarding` skill deliberately runs bulk document intake as Step 2.